**Two settings for a genealogy helper that works slowly**

Family-history research involves long gaps. A genealogy site's Go backend gives a Claude Managed Agents session two in-house functions, one to search parish records and one to save a family-tree node, and the developer does not want execution of those functions to time out while things are quiet.

Both needs are met through `anthropic.SessionToolRunnerOptions`, the configuration for the Go SDK's session tool runner, which executes allowed custom tool calls and sends back results:

```go
runner := client.Beta.Sessions.Events.NewToolRunner(runCtx, session.ID, anthropic.SessionToolRunnerOptions{
    Tools:   []anthropic.BetaTool{searchRecords, saveNode},
    MaxIdle: anthropic.Ptr(time.Duration(0)), // no idle timeout
})
```

`Tools` is the list of custom tools the runner will run. `MaxIdle` set to a pointer to a zero duration switches the idle timeout off. `runCtx` is the cancellable context shared with the app's own event loop, and the runner still stops when that loop returns. An up-to-date SDK matters: older runners can run denied calls.